Every month, Hana pays for Claude to help with her freelance translation work. When she spots an offer for a reduced price, she figures a loyal customer should qualify and tries to apply it to her existing account. Claude responds with "This promotion is not available for your account."

Her current subscription is the reason. That error tells an active paid Claude subscriber that they are ineligible for the promotion, since coupons and promotions are generally only available to users trying out a paid plan for the first time. Hana considers cancelling and coming back later to claim the deal, but that would place her in the other group the same message covers: people who have been paid Claude subscribers in the past. Both current and former paid subscribers are told they are ineligible by this error.